Renewal Watcher (`renewal-watcher`) is a Claude Managed Agent template published in Anthropic's GitHub repository anthropics/claude-for-legal. It scans a contract repository for upcoming renewal and cancel-by deadlines and cross-references what it finds against the team's playbook. Contracts with approaching deadlines, playbook deviations or escalation triggers are flagged, and the agent writes the results up as an alert report.